**Questions about where to show eval inputs for a Claude app**

*Our team already has a transcript viewer. Should the eval's input cases go somewhere else for review?*
No. When the reviewer of an eval for a Claude-powered application has a habitual way of looking at prompts and transcripts, such as a viewer, a favorite notebook or a markdown convention, put the cases there. Matching that workflow raises the odds that the cases are really read.

*What if there is no such tool?*
Write a markdown file. Start with a table whose columns are `id`, `tags`, `expected` and the path of any attached file. After it, give every case its own section with the input inside a fenced block. Make the fence longer than any backtick run in the input, so that a row of backticks in the case cannot terminate the block.

*Can I build a quick web page instead?*
Avoid an ad-hoc HTML page. Text drawn from logs, tickets and transcripts is untrusted, and interpolating it into your own HTML means that a `<script>` pasted into a ticket could run when the reviewer opens the page.

*Is HTML ever acceptable?*
Yes, through the eval report builder. If the cases already follow the row shape that the eval uses for its results, run the builder on them and hand over `report.html`. It escapes, sanitizes and sandboxes the case text.

*Would a short overview save the reviewer time?*
An overview does not replace the inputs themselves. Remarks can go alongside them if they are quantitative, for example a count per tag or a named case and its measured score, rather than a verdict such as "looks reasonable."